**Q: Someone on our team halted the move of our Claude Design projects over to claude.ai artifacts. Does that cancel everything immediately, and will the Compliance API show it?**

It shows up, but it doesn't cancel everything. In the Compliance API activity feed, `GET /v1/compliance/activities`, the activity type `design_systems_migration_stop_requested` records that a member asked to stop a migration of Claude Design projects to claude.ai artifacts before it ended.

The stop only affects work that hasn't begun. From that point the migration starts publishing no further projects, while any project it is already publishing is not interrupted. To find these events, filter the feed by type:

```
GET /v1/compliance/activities?activity_types[]=design_systems_migration_stop_requested
```